**I'm new to HubSpot's API and need to connect contacts, companies and deals. Which numbers go in `associationTypeId`?**

The number depends on the two object types and on the direction of the link. The HubSpot plugin's API reference in anthropics/claude-tag-plugins lists these built-in association type IDs:

| Direction | ID | Primary ID |
|---|---|---|
| contact → company | 279 | 1 |
| company → contact | 280 | 2 |
| deal → company | 341 | 5 |
| company → deal | 342 | 6 |

Between deals and contacts, deal → contact is 3 and contact → deal is 4. When in doubt, confirm the IDs live from `GET /crm/v4/associations/{from}/{to}/labels`, because a stale or misremembered ID silently links the wrong records.